**Q: I assumed that setting `enabled: false` on a listener in the email-agent demo keeps it loaded but paused, so I could still list it in a settings screen. But it's missing from `getAllListeners()`. Bug?**

That is how the code is written. In the email-agent demo from Anthropic's claude-agent-sdk-demos repository, the TypeScript `ListenersManager` class registers a listener file (a script that handles email events) only when two conditions hold: the module exports both `config` and `handler`, and `config.enabled` is true.

A disabled listener is never stored. The manager logs it and moves on:

```typescript
console.log(`Skipped disabled listener: ${module.config.id}`);
```

Because it was never registered, it is absent from `getAllListeners()`, and `getListener(id)` returns `undefined` for it. A file that lacks either the `config` or the `handler` export is not registered either.